**Q: Okay, so suppose I hook Claude up to the Lukka prediction market data. What do people actually do with it? I'm trying to work out whether it fits my research.**

The Claude marketplace listing for Lukka Prediction Markets Data MCP names five typical uses. The first is finding what markets exist on a given topic. The second is comparing implied probabilities, the odds that market prices suggest, across venues such as Kalshi and Polymarket. Tracking how a market's pricing moved is the third, and measuring trends in open interest and volume is the fourth. The last is using market-implied odds as a signal alongside other research. All five involve reading data, which matches the connector's read-only access.